**How to install the scvi-tools skill in Claude Code**

This procedure adds the scVI-Tools skill bundle to Claude Code. The bundle is one skill, named scvi-tools, that opens up deep learning-based single-cell analysis with scvi-tools and the scVerse ecosystem. A researcher who studies chromatin accessibility can install it for its coverage of PeakVI and scBasset, and the same installation includes contrastiveVI for perturbation analysis. Because the bundle is a single skill, one download covers all three models.

**Step 1. Download the skill.** Get the ZIP file for the scvi-tools skill.

**Step 2. Unzip it into the skills directory.** On your own computer, create a new folder named `scvi-tools` inside `~/.claude/skills/` and unzip the archive into it. The skill contains a file called `SKILL.md`, and after unzipping, that file belongs at this exact path:

```
~/.claude/skills/scvi-tools/SKILL.md
```

The resulting layout places `SKILL.md` directly inside the `scvi-tools` folder:

```
~/.claude/skills/
    scvi-tools/
        SKILL.md
```

**Step 3. Confirm the installation.** Start Claude Code and run this command:

```
/skills
```

Look for `scvi-tools` in the list that the command shows. Its presence there is the check that the installation worked.

These steps apply to Claude Code only. In Claude.ai, the ZIP file is uploaded through the skills interface, and no folder under `~/.claude/skills/` is involved.